At its smallest, `client.Files.Upload` in the Claude API Go SDK (1.65.0 or later, no beta header) sets just the `File` field of `anthropic.FileUploadParams`. The file is opened with `os.Open`, scheduled for closing with `defer`, and wrapped by `anthropic.File()` with its name and content type.

```go
f, _ := os.Open("./upload_me.txt")
defer f.Close()

meta, err := client.Files.Upload(ctx, anthropic.FileUploadParams{
    File: anthropic.File(f, "upload_me.txt", "text/plain"),
})
```

The Files API returns metadata in `meta`, and `meta.ID` is the `file_id` for subsequent message requests to reference.